The `HTTPS_PROXY` entry appears once for the setup component and once for the tunnel client when a Claude Enterprise MCP tunnel is installed with Helm behind a forward proxy:

```yaml
setup:
  extraEnv:
    - {name: HTTPS_PROXY, value: "http://proxy.example.corp:3128"}
tunnel:
  client:
    extraEnv:
      - {name: HTTPS_PROXY, value: "http://proxy.example.corp:3128"}
```

Merge these lines into `values.yaml`, reusing keys that are already there, such as `tunnel`. Begin the address with `http://` and leave `HTTP_PROXY` unset. `NO_PROXY` isn't needed, since the forward proxy carries only connections to Anthropic. Networks without a forward proxy skip these values.